Priya, a backend developer, has been tweaking a prompt for days and judging each version by trying one or two questions from memory. She cannot tell whether her edits help. What she needs is a custom prompt evaluation workflow for Claude, a repeatable process for seeing how well a prompt performs.

The Claude Academy course "Claude with Google Cloud's Vertex AI" describes how such a workflow begins. The first step is to write a solid initial prompt. The second is to generate test data that can be fed into that prompt to see how it does. Priya should therefore settle on a first version of her prompt, build a set of test inputs for it, and keep those inputs for the later steps of the evaluation.